Rate limit groups organize the response of Claude's Rate Limits API, with one entry per group. A model group gathers several model versions under a single set of limits. For example, `claude-opus-5-5` and `claude-opus-5-6` appear in one entry in the documented sample response. The remaining groups cover the Message Batches API and the web search tool. Passing the `group_type` query parameter narrows the list to a single type of group.